An IP paralegal ran a name check last week and now needs to find the memo file to forward to the supervising lawyer.

Where the `clearance` skill of Anthropic's claude-for-legal ip-legal plugin saves its trademark triage memo depends on whether a matter is open. If matter workspaces are enabled and a matter is active, the path is:

```
~/.claude/plugins/config/claude-for-legal/ip-legal/matters/<matter-slug>/outputs/clearance-<mark-slug>-YYYY-MM-DD.md
```

Otherwise the memo goes to the practice outputs folder, and Claude surfaces the path to the user:

```
~/.claude/plugins/config/claude-for-legal/ip-legal/outputs/clearance-<mark-slug>-YYYY-MM-DD.md
```

The filename carries the mark's slug and the date, so the paralegal can look for either. When a matter is active, the skill also appends a one-line entry to that matter's `history.md`.